**`content_sha256`: when to send it**

`content_sha256` is the precondition to include whenever you correct a memory in a Claude Managed Agents memory store (beta) that another writer might be changing at the same moment. It carries the hash of the content that you read. The update is applied only if the hash of the stored content still equals that value, which keeps your edit from overwriting a concurrent write. When the hashes differ, fetch the memory again and retry the edit against the fresh state. The technique is known as optimistic concurrency.